**Where does the customer's token go in a Claude request?**

*Linked billing, beta. SDK, CLI and raw HTTP, please.*

In Claude Platform OAuth's Linked billing, the customer's OAuth access token replaces your operator service account's credential. Over HTTP, send it as a bearer token in the `Authorization` header and omit `x-api-key`. For the `ant` CLI, set `ANTHROPIC_AUTH_TOKEN` for the command. In the Anthropic SDK, pass it as the authentication token when building the client, shown here in Python:

```python
import anthropic

client = anthropic.Anthropic(auth_token=customer_access_token)

message = client.messages.create(
    model="claude-opus-5-6",
    max_tokens=1024,
    messages=[{"role": "user", "content": "Summarize this ticket"}],
)
```

Unset `ANTHROPIC_API_KEY` wherever you do this, since some clients send the key instead and Anthropic can bill you.